An administrator at a research lab wants a person to look at any shell command that the provider failed to review. The lab runs Claude Desktop 19.39161.1 or later on 3P with Amazon Bedrock Mantle, where Claude tab sessions in **Manual** mode ask the inference provider to review Claude's shell commands.

When a command gets no verdict from that review, the organization's `builtinToolPolicy` decides. By default the command runs, though Claude can refuse it if the request's content prevented the review, for instance because the request was too long. Setting `Bash` to `"ask"` in `builtinToolPolicy` makes Claude ask the user first, which is what the lab wants.

On the Claude 3 models (including 3.5 and 3.7), Claude Opus 4 and 4.1, and Claude Sonnet 4 and 4.5, the main conversation never asks for the review, so the policy decides every command.